Before Claude can work on code remotely, it needs a place to run and a copy of the project. Claude Code supplies both: an isolated virtual machine that already has common development tools and language ecosystems configured, and a clone of the selected GitHub repository inside it. This happens at the start of a cloud session, the kind of Claude Code session that does not run on the user's computer.